**I picked the wrong type when I created an environment with the Claude platform's beta Environments API. I figure I can just send an update with a different `config.type` and switch it over. Will that work?**

It won't. An environment's type is fixed once the environment has been created. When the `config.type` you send differs from the type stored for that environment, the beta Environments API answers with HTTP status 400 and the error code `invalid_config_type_change`. The accompanying `details` object is a `BetaInvalidConfigTypeChangeErrorDetails`, which repeats `error_code: "invalid_config_type_change"`. Keep `config.type` equal to the stored type in your updates.